**Q: I want tool arguments from Claude's Messages API to show up in my client as they're written. Will they always trickle in bit by bit?**

Fine-grained tool streaming provides this, with one exception. It sends a tool's input to your client as Claude writes it, and the server does not first buffer and check the JSON.

The exception involves strict tools, whose inputs are made to follow the tool's JSON Schema through strict tool use. On models later than Claude 5.5, a strict tool's input can arrive in larger parts, or all at once. If you use strict tools on those models, write your client so it copes with big chunks or a single complete delivery.